**Getting an enforced bound on subagents with Claude Opus 5**

An enforced ceiling on subagents in the Claude Agent SDK comes from settings that Claude Code applies whatever Claude chooses to do, and not from prompt text. With Claude Opus 5, the `claude_code` preset's line and the Opus 5 prompting guide's instruction influence delegation without bounding it. The enforced settings are `CLAUDE_CODE_MAX_SUBAGENT_SPAWN_DEPTH` for nesting, `CLAUDE_CODE_MAX_CONCURRENT_SUBAGENTS` for simultaneous subagents, and `max_budget_usd` (Python) or `maxBudgetUsd` (TypeScript) for spend. Releases older than Python SDK v0.2.127 or TypeScript SDK v0.3.219 lack some of them or default differently.

```python
options = ClaudeAgentOptions(
    allowed_tools=["Read", "Grep", "Glob", "Agent"],
    env={
        "CLAUDE_CODE_MAX_SUBAGENT_SPAWN_DEPTH": "1",
        "CLAUDE_CODE_MAX_CONCURRENT_SUBAGENTS": "5",
    },
    max_budget_usd=5.0,
)
```